**We're on Amazon Bedrock with Claude Opus 4.8. Does every request now pause and resume automatically, or do we have a say?**

You have a say. Resumable Messages is a beta, identified by the beta header `resumption-2026-10-08`, and it applies to a request that enables it. Such a request can pause, with or without streaming, and the paused turn can be resumed when the response holds an `available` token in `stop_details.resumption`.

`claude-opus-4-8` is a supported model, as are others such as `claude-sonnet-5-6` and `claude-haiku-5-5`. Check which Bedrock route you call, though. On `bedrock-runtime`, the beta works through InvokeModel only, not Converse, and it isn't available in AWS GovCloud. The Claude API, Claude Platform on AWS, Claude Models on Google Cloud and Microsoft Foundry also offer it in beta.